**Questions new users ask about the `anthropic` Python package**

*What does a simple call to Claude look like?*
It is one method, `client.messages.create`, given a model name, `max_tokens` and the conversation:

```python
import anthropic

client = anthropic.Anthropic()
response = client.messages.create(
    model="claude-opus-5-6",
    max_tokens=16000,
    messages=[{"role": "user", "content": "What is the capital of France?"}]
)
```

*Where do standing instructions for the model go?*
They form the system prompt, which has its own top-level parameter, `system`. It sits beside `model`, `max_tokens` and `messages`:

```python
response = client.messages.create(
    model="claude-opus-5-6",
    max_tokens=16000,
    system="You are a helpful coding assistant. Always provide examples in Python.",
    messages=[{"role": "user", "content": "How do I read a JSON file?"}]
)
```

*Can I point the client at another server without editing code?*
Yes. Set the `ANTHROPIC_BASE_URL` environment variable. The in-code alternative is the `base_url` argument of `Anthropic(...)`.

*My network needs a proxy. Can I hand the SDK my own HTTP client?*
You can, through the `http_client` argument, but the class matters. Choose `DefaultHttpxClient` for synchronous code and `DefaultAsyncHttpxClient` for async code, since both carry the SDK's default timeouts and connection limits.

*The SDK is built on `httpx2` since version 1.0, so why not pass `httpx2.Client` directly?*
A raw `httpx2.Client` is to be avoided because the SDK's own classes are what preserve those defaults. A client from the separate `httpx` package must never be passed at all.